**Q: I've been burned by reports showing $0 where the data was simply missing. I'm told alts-brief won't print a zero in that case. True?**

True. The alts-brief skill in Anthropic's Claude for Financial Advisors plugin holds that a zero is not the same as "not reported." A figure that comes back empty or zero from a platform that doesn't carry it is marked "not available", never `$0` or `0%`. The reason is practical: "$0 unfunded" tells an advisor the commitment is fully drawn, which is a different and possibly wrong statement. A zero goes in a cell only when the platform reports it as a real value for that field.